**Q: Arguments for `anthropic_beta_organization_webhooks`?**

There are three, and all of them are optional. This data source in the Anthropic Terraform provider (`anthropics/anthropic`, in public beta) lists webhook endpoints and accepts:

- `betas` (List of String), which holds additional values for the `anthropic-beta` header.
- `max_items` (Number), which caps how many items are fetched.
- `order` (String), which sets the sort order by `created_at`.

A block that sets two of them looks like this:

```hcl
data "anthropic_beta_organization_webhooks" "oldest" {
  max_items = 10
  order     = "asc"
}
```

The remaining top-level attribute, `items`, is read-only and holds the webhook endpoints that come back.